**Q: Company financials through Alpha Vantage in Claude: what's available, and which tools?**

The Alpha Vantage MCP Server in the Claude marketplace can pull company fundamentals and financial statements. It also returns common valuation figures: P/E ratio (price to earnings), EPS (earnings per share), market cap (market capitalization) and dividend yield. Three of its tools relate to this kind of company data: `COMPANY_OVERVIEW`, `BALANCE_SHEET` and `CASH_FLOW`. The last two take their names from the balance sheet and the cash flow statement, two of the standard financial statements.